`backup_file` returns either the result of `shutil.copy` or `None`. This sample Python function for the Claude API's text editor tool (`str_replace_based_edit_tool`) builds the copy's name from a UUID, a hyphen and the file's base name, then copies the file into `backup_dir` if `os.path.exists(file_path)` is true. Choose a `backup_dir` outside the directories that Claude can edit.

```python
def backup_file(file_path, backup_dir):
    """Create a backup of a file before editing."""
    # Keep backup_dir outside the directories that Claude can edit
    backup_name = f"{uuid.uuid4()}-{os.path.basename(file_path)}"
    if os.path.exists(file_path):
        return shutil.copy(file_path, os.path.join(backup_dir, backup_name))
    return None
```